Every other system at a bike-share company encrypts with keys from the company's own key management service, and the engineer behind its rider-support assistant wants the Claude Platform workspace to match. She has set aside an hour on Friday to make the change and confirm it.

The fitting option is a customer-managed key, also called CMEK: an encryption key held in your own key management service that encrypts your data. Without one, Anthropic encrypts the data with an Anthropic-managed key, so the workspace is already encrypted today. Her one-hour window is too short, because a customer-managed key can take up to a day to take effect on a workspace that already serves traffic, and this one does. Confirmation belongs on the next day's schedule. Attaching a key is permanent and turns off some features, so she should check which ones before attaching it.